# Briefing: troubleshooting Zoom desktop SDK apps, with a focus on Windows

**Scope.** This briefing collects the desktop guidance from "SDK Logs & Troubleshooting", a reference in the Zoom plugin published in Anthropic's knowledge-work-plugins GitHub repository.

**Turning logs on.** The reference gives one C++ snippet for the Windows, macOS and Linux SDKs. It sets a flag that enables logging and a prefix for the log files:

```cpp
initParam.enableLogByDefault = true;
initParam.logFilePrefix = L"zoom_sdk";
```

**Finding the files.** On Windows, logs go by default to `%APPDATA%\ZoomSDK\`. The macOS default is `~/Library/Logs/ZoomSDK/`, and on Linux it is the working directory. Teams that also ship mobile builds will find iOS logs in the app's Documents directory and Android logs in the app's files directory.

**Windows codes.** Two entries in the error code list are marked as Windows codes:

| Code | Meaning |
|---|---|
| 8 | SDK not authorized |
| 100000400 | Meeting join failed |

**Missing pieces in deployment.** A "DLL not found" error may come from missing files. The solution given is to copy all DLLs from the SDK bin folder, and the reference stresses the word by writing it as "ALL". A project with a browser client can hit a comparable gap on the server side: a SharedArrayBuffer error may be caused by missing headers, and the fix is to add COOP/COEP headers to the server.